**The `/past_webinars/{webinarId}` endpoints**

`/past_webinars/{webinarId}` is the Zoom Meetings API path prefix for data about past webinars. Five operations sit beneath it, all using GET, and they return absentees, past instances, participants, poll results and Q&As. The Meetings endpoint inventory of the Zoom plugin in Anthropic's knowledge-work-plugins repository gives their paths and operation IDs as follows.

```
GET /past_webinars/{webinarId}/absentees     webinarAbsentees
GET /past_webinars/{webinarId}/instances     pastWebinars
GET /past_webinars/{webinarId}/participants  listWebinarParticipants
GET /past_webinars/{webinarId}/polls         listPastWebinarPollResults
GET /past_webinars/{webinarId}/qa            listPastWebinarQA
```